A 16,384-token output cap, which limits the tokens in one agent turn, sits above the length of most turns yet usually proves fatal to an attempt that it ends. In Anthropic's repository-task runs capped at 128,000, only 0.56% of Claude Opus 5.5 turns, 0.46% of Claude Fable 5.1 turns and 1.7% of Claude Fable 5.2 turns were longer than 16,384 tokens. Among attempts that the smaller cap ended, 1 of 66 passed for Opus 5.5, 9 of 117 for Fable 5.1 and 20 of 226 for Fable 5.2.